**Test connection as a pre-enforcement check**

**Test connection** has Claude send a synthetic test prompt to the URL and headers currently typed in the Inference hooks endpoint form (Claude Enterprise), rather than the saved values. A successful run states whether the AI security server answered allow or deny, which exposes a deny-everything default before enforcement begins. The request contains no file frame, the frame type used for file checks (beta). Success therefore says nothing about whether the server inspects file frames or accepts large request bodies.